**Reacting to clicks on empty backdrop space**

A Claude Code mod can change its animated backdrop when someone clicks the empty area beside the conversation in the Desktop app's Code tab. Two conditions apply: the mod set the theme with `$.theme.set`, and the spot clicked isn't covered by the app. Rapid clicking is throttled, with everything past two clicks per second discarded. The JavaScript hook for this listens to `ui.pointer`; below, it flips a number named `warm` that feeds a `Shader` element, which needs Claude Code v2.1.326 or later.

```javascript
let warm = 0

export function register(on) {
  on('ui.pointer', async ($, e, next) => {
    warm = 1 - warm
    $.ui.invalidate('ui.render')
    return next(e)
  })
}
```